Whenever a protein biochemist asks an AI for troubleshooting ideas, she gets textbook advice that ignores her particular system. Her workaround is a long paragraph about her project, saved in a text file and pasted at the top of each new conversation.

AIs tend to give generic answers unless they have context about a person's work, and the Claude Academy course AI Fluency for Scientists (beta) devotes a section to the problem, titled "Give AI the context and goals it needs." It shows what an AI needs to know in order to be helpful and how to make that context persist between sessions, which is what her pasted paragraph is trying to achieve. She would finish the section with an AI that already knows her research, her methods and her goals, along with five experiments to try with it.